**Approving tool calls without writing a confirmation handler**

*My Claude Managed Agents session is stuck waiting for someone to okay a tool call. Can I answer from the `ant` CLI, and what choices do I get?*

Attach with `ant beta:sessions connect` and the session ID (CLI version 1.32.0 or later). While a tool call is waiting for approval, the input line is replaced by **Allow tool call?** You'll meet that prompt under an `always_ask` policy, and also under `auto` when the server reaches no determination about the call.

Three answers are offered: **Yes**, **No**, and **No, and tell the agent why**. The CLI sends whichever you select as a `user.tool_confirmation` event. If you type a reason, for example "edit the staging config instead", that text travels in the event's `deny_message`.